After a merger, two landscaping companies sit under one parent organization, each with its own Claude organization. A developer lining up their security results side by side started a lookup table to translate one company's item keys into the other's.

The table is unnecessary. In Security posture, the claude.ai page that compares settings with Anthropic's recommended controls, each control has an identifier that is the same for every organization; single sign-on is `sso_enabled` in both companies. Each control also has a display name.

The Compliance API's current-results endpoint reads one organization per call and gives `id`, `display_name`, and `rating` for each control it lists. The developer calls it once per company, joins on `id`, and prints `display_name`:

```python
def index_by_id(controls):
    return {c["id"]: c for c in controls}
```

The response leaves out some controls, so the join should allow for missing entries.